An indie game studio is registering its iOS puzzle game so that a Claude-driven hint character can run without an embedded key. A developer suggests billing the test workspace for now and moving the registration to the production workspace at launch.

That move is not possible. The registration is an app integration for App Attest, the method that authenticates iOS and macOS apps calling the Claude API directly. Each app integration belongs to exactly one workspace, chosen from the **Workspace** dropdown menu in the Claude Console at creation, and the choice can't be changed later. The studio should select the workspace that it wants billed for the game's usage.

One more check comes first. App Attest doesn't work in a workspace where Anthropic Human Review is turned off, so the selected workspace must have it on.